A freight broker's back-office tool is written in Python and already describes its records with Pydantic classes. The developer wants Claude to fill one of those classes from the text of a carrier's bill, without maintaining a second description of the same fields.

Structured outputs, the Claude Platform feature that makes a response follow a JSON schema sent with the request, accept such a class in the Python SDK. Create an `anthropic.Anthropic()` client, call `client.messages.parse(...)`, and pass the `BaseModel` class itself as `output_format`:

```python
import anthropic
from pydantic import BaseModel


class Invoice(BaseModel):
    invoice_number: str
    date: str
    total_amount: float
    customer_name: str


client = anthropic.Anthropic()
invoice_text = "Invoice #12345, 2024-01-15, Acme Corp, Total: $500.00"

response = client.messages.parse(
    model="claude-opus-5-6",
    max_tokens=4096,
    output_format=Invoice,
    messages=[
        {"role": "user", "content": f"Extract invoice data from: {invoice_text}"}
    ],
)
```

The extracted result is then available as `response.parsed_output`.